**Five restarts, six attempts**

Five restarts is the ceiling for an agent in a Claude Code dynamic workflow (a script coordinating many subagents), and manual restarts made with `r` use up the same allowance. A stall on the sixth attempt causes the script's `agent()` call to fail, and the start of the error explains why. If the six attempts didn't all end the same way, the error names each ending in sequence and begins with `agent abandoned after 6 attempts`.